An approved proposal in the Model Context Protocol (MCP) community still has work ahead of it: the specification text, the reference implementation and conformance remain outstanding. A Specification Enhancement Proposal (SEP) in that position has the status `accepted`. A SEP that the Core Maintainers declined gets `rejected` instead. The Core Maintainers make the decision in both cases, and afterward the SEP's sponsor, the person representing the group that backs it, is the one who sets the status.